Does your agent need a person to approve tool calls, custom logging, or tools that execute only under certain conditions? Those requirements favor the manual agentic loop, in which you write the request, tool execution and result cycle against the Claude Messages API yourself. An agent with custom tools and none of those needs should normally start from the recommended option, the Claude SDK's beta tool runner, which handles that cycle automatically.